A company can be approved by Anthropic yet find the terms for Enterprise Frontier Safeguards (EFS, beta) closed to it. It can still get the data retention exemption for Covered Models (those requiring data retention) in Finish setup wherever Legacy zero data retention applies, but EFS itself goes through **Contact support**. The Verification Portal marks this case as **You're approved** with a **Set up organizations** button. When the next step is simply to proceed to setup, the page reads **Approved** with **Finish setup**.